# Worked example: two ways to start deal sourcing with `/source`

The private-equity vertical plugin in Anthropic's anthropics/financial-services repository on GitHub offers a slash command named `/source`. Its file, `plugins/vertical-plugins/private-equity/commands/source.md`, describes it as "Source deals — discover companies and draft founder outreach". The command accepts a sector or criteria as its argument, and two cases show how that argument shapes the start of a run.

**Case 1: criteria are given.** An associate types the command followed by the example from its argument hint:

```
/source industrial services in Texas $10-50M
```

Because criteria accompany the command, Claude's instruction is to use them.

**Case 2: no criteria are given.** A second associate types the command alone:

```
/source
```

With nothing to go on, Claude is instructed to ask the user for sector, size, geography, and deal parameters.

**What follows in both cases.** The command directs Claude to load a skill called `deal-sourcing` and run a sourcing pipeline with three steps:

1. Discover target companies.
2. Check the CRM, the customer relationship management system, for existing relationships.
3. Draft personalized founder outreach emails.

The third step is worded as drafting the emails. According to the repository's README, its agents draft work product for review by a qualified professional, and "every output is staged for human sign-off." The README adds that the agents do not make investment recommendations or execute transactions, and that users are responsible for verifying outputs.